Unrequested 5-minute cache writes can turn up in the usage data of a Claude API request, as a nonzero `ephemeral_5m_input_tokens` value inside `cache_creation`. If the request involved web search or another server tool, there is a known explanation in Claude's prompt caching: the results of server tools get cached automatically, without the developer asking for it.